**A hold on `wait`: what it is and what ends it**

A hold is the period in which an application leaves Claude's `wait` call unanswered, as part of async tools on the Claude Messages API. The response has already returned, so nothing stays open during it. Hold only when a tool call is running and `wait` is the sole call in the response. The hold ends at the earliest of three events:

- A running call has a result to send.
- The user sends a message.
- The time limit passes.